# Scope, burden, privilege and other grounds: the analysis step of `/subpoena-triage`

In the litigation-legal plugin from Anthropic's claude-for-legal repository, the `/subpoena-triage` skill examines a served subpoena from four angles. Several of them depend on the "researched rule," meaning the forum's rule of civil procedure that Claude looks up in the skill's Step 0.

**Scope and relevance.** The first question is whether the requested categories map to documents that the company plausibly has. The second is whether any category is a fishing expedition, which the skill describes as overbroad and untethered to the claims or defenses of the underlying case. The third concerns place of compliance and geographic reach. Those limits differ for trial, document and deposition subpoenas, so the researched rule is applied.

**Burden.** This analysis covers the custodians implicated, the systems searched and the time period. Volume is estimated roughly as small, medium, large or extreme. Cost is considered too: third-party responders may have cost-shifting available, and that possibility has to be checked against the researched rule.

**Privilege.** According to the skill, attorney-client privilege or work product is almost always implicated for anything legal-related, and often for communications involving in-house or outside counsel. Other privileges are checked as well: trade secret, HIPAA if applicable, state privilege and common interest. A privilege log, which records what is withheld as privileged, will be required, and its format is flagged according to the plugin's `CLAUDE.md` configuration.

**Other objection grounds.** Four remain. Confidentiality asks whether a protective order is needed. Duplication asks whether the requester already has the material from another party. Non-possession applies when the company lacks what is sought, and it is to be documented with specificity. Improper service is tested against the researched rule's service requirements.